The `check-mcp-urls` workflow in the anthropics/claude-for-financial-advisors repository probes every connector URL on pull requests that touch `.mcp.json`. Contributors also have checks of their own to make before pushing. They confirm that any relative paths referenced from a `SKILL.md` exist and that these three files are valid JSON:

```
.claude-plugin/plugin.json
.claude-plugin/marketplace.json
.mcp.json
```